**Sort order of `GET /v1/compliance/organizations`**

`GET /v1/compliance/organizations`, the List organizations endpoint of the Claude API's Compliance API, sorts its results by creation date in ascending order. The oldest organizations under the parent organization come first in the `data` array, and more recently created ones follow. Each entry's creation time is visible in its `created_at` field, so an organization created in 2024 appears ahead of one whose `created_at` is `2025-03-12T18:22:41.123456+00:00`.